**My dashboard reads `request_counts.canceled` straight from the cancel response to report how many Claude requests were stopped. Safe approach?**

Not at that moment. In a sample response returned right after a Message Batches API cancel call, the counts for a two-request batch look like this:

```json
"request_counts": {
  "processing": 2,
  "succeeded": 0,
  "errored": 0,
  "canceled": 0,
  "expired": 0
}
```

Both requests are still listed under `processing`, and none is counted as `canceled` yet, because the batch's `processing_status` is only `canceling`. Poll until the status reaches `ended`, then read `request_counts`. Some requests might have been processed before the cancellation and have results of their own.